**Briefing: Clay's Internal Use of Claude**

**Company.** Clay runs an AI-powered platform that helps RevOps (revenue operations) and growth teams send highly personalized sales outreach at scale. It brought in Claude through the Claude Platform to satisfy users who wanted quality and cost-effectiveness together. Anthropic's case study shows that Clay also applied Claude to its own operations, often together with Claygent, Clay's AI research agent.

**Use 1: market landscape categorization.** Clay parsed Slack messages to pull out URLs of relevant tools. Claygent scraped information about them, and Claude categorized that information into a Notion database.

**Use 2: data collection and resource optimization.** Claygent and Claude automated the gathering of 10-K URLs, LinkedIn profile summaries and contact research covering podcasts, events and panels. This saved Clay hundreds of hours.

**Use 3: feedback insights.** Claude categorized and tagged feedback so that it could be used for product analysis.

**Rationale.** Two of the three uses are categorization tasks, an area that Yash Tekriwal, Clay's Head of Education, called difficult: "retaining and categorizing data accurately is a major challenge." He said manual processes take a lot of time and are prone to human error, with accuracy often between 50% and 70% even when there are incentives for quality. Tekriwal holds that AI is better for these repetitive tasks, so that people can turn to more complex, creative work.

**Effect on the company.** In Tekriwal's words, "AI-powered tooling has definitely been a multiplicative force for where we're at size-wise."